Twinkle Hub, a government open data service in the Claude marketplace, makes two statements about provenance in its listing. First, every response states its source and licence. Second, content that Twinkle Hub generates itself is labelled, and the listing says that such content is never presented as an official record.